While extending an inherited billing script for a resume-polishing service, a developer finds two similarly named reporting APIs and wonders whether she needs a second credential to use both.

One Console Admin API key is enough. This key manages the Claude Console organization it was created in and has no scopes to choose, so a program holding it can call either API:

| API | Purpose |
| --- | --- |
| Usage and Cost Analytics API | Report token usage and cost |
| Usage and Cost API (legacy) | Report usage and cost |

The names differ by a single word, "Analytics". The Usage and Cost API is the one marked legacy, a label that the Usage and Cost Analytics API doesn't carry. If the inherited script calls the legacy API and her new report calls the Analytics one, the same key serves both.